Chat, screen share, settings and virtual backgrounds come included in a pre-built Zoom video interface that is not tied to one web framework: an app written in vanilla JS, Next.js, Angular, Vue or React can use it. A developer can select the features to turn on and adjust the themes. These claims come from the Zoom plugin's `ui-toolkit/web` skill, a reference for Claude, and the library they describe is the Zoom Video SDK UI Toolkit.